**Changing one field of a tool call without dropping the rest**

A Claude Code hook that wants to edit only the command of a Bash call faces a catch: the rewritten input overwrites the whole original object, and fields left out disappear. The safe approach is to copy the complete input and alter just the part that needs changing. In a `jq`-based PreToolUse hook (one that fires before the tool call), this expression does it while replacing `sk_live_` keys with `REDACTED`:

```
.tool_input | .command |= gsub("sk_live_\\w+"; "REDACTED")
```

Its result is what the hook returns as `updatedInput` inside `hookSpecificOutput`.